`provider_config` is an optional body parameter of the Claude API's beta Update External Key endpoint. It holds the KMS (key management service) provider identity and auth coordinates for an organization's CMEK config. The value is a `BetaAWSExternalKeyConfig`, a `BetaGCPExternalKeyConfig`, a `BetaAzureExternalKeyConfigParam`, or null. It cannot be changed once any workspace references the config, and for a Google Cloud key the provider and `key_name` can never be changed.